An internal service without a public route is reachable by tools that execute within the same network. Likewise, an organization can apply its own compliance and audit controls when tools run on hosts it configures, logs, and audits itself. Both situations point to a self-hosted sandbox in Claude Managed Agents (beta), where your worker program runs the bash, file, and custom tools.